An IT administrator at a logistics firm has been emailing developers a reminder not to let Claude Code update to anything older than 2.1.323. Some teams put their own lower number in a project's settings anyway.

The `minimumVersion` setting replaces the emails. It can go in any Claude Code settings file: user (`~/.claude/settings.json`), project (`.claude/settings.json`), local (`.claude/settings.local.json`) or managed, which is what the organization deploys. Placed in managed settings, it pins an organization-wide minimum that user and project settings can't override:

```json
{
  "minimumVersion": "2.1.323"
}
```

The value is a string holding a version number. The key is unset by default, and Claude Code ignores a value that isn't a valid version, so the administrator should check the number for typos. This floor applies to background auto-updates and `claude update` only, and it doesn't block startup.